**Zod `.min()` and `.max()` with custom messages on a string input**

On a Zod string, `.min()` and `.max()` set length bounds, and each accepts a custom error message as its second argument. The sample `example_search_users` tool in the Node/TypeScript guide of Anthropic's mcp-builder skill, which covers v1 of the MCP TypeScript SDK, uses them on its `query` field. That field has a lower bound of 2 characters and an upper bound of 200.

```typescript
query: z.string()
  .min(2, "Query must be at least 2 characters")
  .max(200, "Query must not exceed 200 characters")
  .describe("Search string to match against names/emails"),
```